"List cost" is the name Claude Managed Agents gives to the running total that it compares with a session budget, the optional spend cap on a session. The platform computes it continuously at public list rates. Model tokens enter the total at the list price of whichever model served them, web searches enter at $10 per 1,000, and the time the session spends running enters at $0.08 per hour. New model requests stop being issued once this total reaches the cap.